**Choosing between data sharing and Claude Opus 5.5 in Claude Code on Google Cloud**

A project on Google Cloud's Agent Platform (formerly Vertex AI) with no zero data retention confirmation for Claude Opus 5.6 has a choice to make. It can accept sending prompts and responses to Anthropic, with retention of at least 30 days, by following the data sharing step on that model's page in Google's Claude on Google Cloud models listing, once per location in use. Or, when zero data retention is needed, it can move Claude Code to Claude Opus 5.5 through the confirmation steps with the Anthropic account team. While sharing stays off, Opus 5.6 requests fail with a 403 `requires data sharing` error.